**Writing the ticket for our Owner. Exactly what should they revoke on the Claude Enterprise MCP tunnel that our install was mistakenly attached to?**

Ask for two things, both on that wrong tunnel's page in claude.ai (**Organization settings > Tunnels**):

1. The tokens that your install and its added hosts used there, except any token that one of that tunnel's own installs still uses.
2. The certificate authority (CA) whose fingerprint matches your install's, unless you are keeping it.

You keep the CA when another install on the wrong tunnel, even a stopped one, prints the same fingerprint. Do that comparison before filing the ticket, since revoking a CA fails requests immediately on installs that use it. For research preview tunnels, release 3.0.0 or later is required.